**Q: Checking my understanding: if an MCP server has no PRM, Claude.ai looks for authorization server metadata only at the root well-known URL?**

A: That is correct, per the draft deprecation announcement (effective January 8, 2026) in Anthropic's anthropics/claude-ai-mcp repository. Without Protected Resource Metadata (PRM), metadata discovery is root-based only. For the example Model Context Protocol (MCP) server `https://mcp.example.com/v1/mcp`, Claude.ai tries:

```
https://mcp.example.com/.well-known/oauth-authorization-server
```

It no longer tries the path-aware version, which has the server's path appended:

```
https://mcp.example.com/.well-known/oauth-authorization-server/v1/mcp
```

Should the root lookup fail too, the client falls back to default endpoint conventions (`/authorize`, `/token`, `/register`) at the server's origin.